**Q: My agent runs on a model with a huge context window, so I never hit the limit. Is compaction on the Claude API pointless for me?**

No. The hard limit is only one of two problems that compaction handles. On a smaller window, an agent whose context keeps growing eventually reaches the limit and stops. On a larger window, it can instead accumulate so many tokens that context rot sets in: as the token count rises, recall of information in that context gets less accurate.

Compaction, available on the Claude API as the `compact_20260112` context edit under the `compact-2026-01-12` beta, addresses both by replacing older conversation with a model-generated summary. A large window protects you from the cutoff, but not from degraded recall.